**Retrying a refusal when `tool_choice` is `any` or `tool`**

Forcing a tool on a Claude request, or setting `output_config.format`, decides how a refusal of it can be retried for credit: the original body goes out again, with no assistant message added. (Had server tools run as well, the token would be unredeemable.) With a forced `tool_choice`, appending the partial response draws this 400 error from the fallback credit beta, `fallback-credit-2026-07-01`:

```text
fallback_credit_token: the appended-assistant retry form is not available for requests with a forced tool_choice; resend the original request body (without the appended assistant message) to redeem this token.
```